Every request from a newsroom's copy-editing tool carries the same lengthy style guide, followed by one short article. At the morning rush, dozens of these requests go out at once, and the editors' budget mostly pays for the repeated guide.

Prompt caching in the Claude API suits repeated content like this and brings pricing benefits. It is set with `cache_control`, and the cache has defined durations.

Three details need attention in this design. First, prompt caching supports pre-warming, which is relevant before the rush, but pre-warming rejects certain things. Second, some changes invalidate the cache, which matters whenever the request is altered. Third, the timing of concurrent requests has to be accounted for, and a burst of simultaneous articles is that case. The durations, the rejected items, the invalidation rules, the timing guidance and implementation examples are at `https://platform.claude.com/docs/en/build-with-claude/prompt-caching.md`.